An app acting on behalf of Zoom users sends its authorization code to the token URL with the body `grant_type=authorization_code&code=$ZOOM_AUTH_CODE&redirect_uri=$ZOOM_REDIRECT_URI`. The request is a form-urlencoded POST, authenticated with a Basic header made by base64-encoding the client ID and client secret. In the Zoom plugin's OAuth runbook, part of the partner-built plugin for Claude, this is the user auth-code exchange:

```bash
curl -X POST "https://zoom.us/oauth/token" \
  -H "Authorization: Basic $(printf '%s:%s' "$ZOOM_CLIENT_ID" "$ZOOM_CLIENT_SECRET" | base64)" \
  -H "Content-Type: application/x-www-form-urlencoded" \
  -d "grant_type=authorization_code&code=$ZOOM_AUTH_CODE&redirect_uri=$ZOOM_REDIRECT_URI"
```